**Predicting the next release for slower-channel devices**

To tell users ahead of time which Claude Desktop version is coming, look in the changelog for the release dated this Thursday; it is usually the one slower-channel devices receive the following Thursday. Anthropic's aim is a weekly Thursday move to the newest `stable` release with at least seven days behind it. This is not a commitment, and a critical security fix is one reason the day or the release could change. The roughly one week of notice applies to devices whose `releaseChannel` is `staggered`.